Researching keywords with live cost per click (CPC) and search volume, then launching and optimizing pay-per-click (PPC), paid social and retail media campaigns, is a set of tasks that one Claude marketplace plugin claims to cover. Its listing says these tasks can be done from Claude, using the MCP server that Adspirer hosts. That plugin is the Adspirer Advertising Agent.